The fullscreen-mode clipboard in Claude Code was updated in version 2.1.161. On Linux it now uses `wl-copy`, `xclip` or `xsel` when they are available, and it copies to both the clipboard and the PRIMARY selection so that middle-click paste works. The same version changed `/mcp`: claude.ai connectors that the user has never signed in to are collapsed behind a row labeled "Show unused connectors".